**How plan-zoom-product begins its workflow**

`plan-zoom-product`, the skill in the partner-built Zoom plugin for Claude that chooses which Zoom surface to build on, opens its workflow with two steps. Step one tells Claude to identify the user's actual goal. Step two tells Claude to classify the problem into one of these kinds: automation, embedded meetings, custom video, in-client app behavior, event delivery, AI tooling, or support/phone/contact-center work. The recommendation of a Zoom surface comes later in the workflow, after this classification.